**Fine to split a Zoom Team Chat JID into pieces if I can see the pattern?**

Not on the strength of a pattern you noticed yourself. A JID identifies a user or bot in Zoom Team Chat, and the partner-built Zoom plugin for Claude advises against picking one apart. The JID formats quick guide in the plugin's team-chat skill (anthropics/knowledge-work-plugins repository) says: "Don’t parse structure unless Zoom explicitly documents the format you need." The exception is narrow. Parsing is left open only when Zoom itself has explicitly documented the format, and only when that is the format your code depends on. Without such documentation from Zoom, follow the guide's other tips: treat the JID as an opaque identifier and store it exactly as received.